After a workspace has been archived successfully through the Claude API, the caller receives HTTP 200 and a JSON description of that workspace. The body includes a timestamp in `archived_at` (for example `2024-11-01T23:59:27.427722Z`), an identifier in `id` (for example `wrkspc_01AbCdEfGhJkLmNpQrStUvWx`), and the value `"workspace"` in `type`. This return value of the beta Archive Workspace endpoint is named `BetaWorkspace`.